**Why a Claude Tag admin may not see the federated connections page**

A missing navigation item under **Claude Tag**, or a dialog message containing "isn't enabled for your organization yet", has a simple test: ask an organization Owner, or an admin with full Claude Tag management permission, to open the page. Channel managers and admins with permission for specific channels only don't see the item at all. When it's absent even for the fully permitted account, the cause is the organization's compliance configuration, which excludes Claude Tag's **Federated agent access**.